`client.beta.organization.claude_tag.bundles` is the Python SDK namespace for Claude Tag Bundles, the named sets of access that Claude uses in Slack channels and workspaces. The client is created with `anthropic.Anthropic()`:

```python
client = anthropic.Anthropic()

bundles = client.beta.organization.claude_tag.bundles.list()
```

These methods call the Claude Tag API, which is in beta under the header `experimental-claude-tag-2026-10-21`. It is available to Claude Enterprise organizations only.